A site reliability engineer wants Claude Desktop activity in the team's observability stack, tied to the person using the app. His first plan is to configure a collector address on every laptop.

The Claude apps gateway can hand this out centrally. When `gateway.yaml` sets both `telemetry.forward_to` and `listen.public_url`, the configuration that Claude Desktop fetches from `/user/bootstrap` includes an OTLP endpoint pointing at the gateway itself, together with the signed-in user's identity attributes. Claude Desktop sends its telemetry exports there, and the gateway relays what it receives to the `forward_to` destinations.

Both settings are needed before the gateway includes the endpoint and the attributes. The relay is also not something to write in a policy's `desktop` block: the gateway computes it and fails at boot if the block contains that key. The policy still needs a `desktop` key to be served at all.